An organization that wants to force-install plugins in Claude Code, or to allowlist or block the marketplaces used there, has an admin configure managed settings. Deciding what members get in claude.ai chat and Cowork is an Owner's job and is done plugin by plugin, by choosing among **Required**, **Installed by default**, **Available to install**, and **Not available**.